A recipe-planning app already calls Claude from one Google Cloud project. The team creates a second project for its new grocery-list service, expects the earlier setup to carry over, and sees its calls fail.

With Claude Models on Google Cloud (Anthropic managed), the Claude API run by Anthropic with access and billing handled by Google Cloud, every project has its own Anthropic organization. The setup steps have to be repeated in the new project, beginning at step 2, which enables two services:

```bash
gcloud services enable claude.googleapis.com \
  anthropic-managed-claude.cloudpartnerservices.goog \
  --project=my-project-id
```

Here `my-project-id` stands for the new project's ID. The first service, `claude.googleapis.com`, serves the API, and calls fail without it. The second attributes the project's usage to the Marketplace subscription. The team then continues with the remaining steps, starting by clicking **Activate** on the Claude page in the Google Cloud console to set up the organization.